Connector URLs change when a Claude Enterprise MCP tunnel marked "This is a beta tunnel" is replaced, since the new tunnel has a new domain. An Owner adds each connector that wasn't added during setup, and members are asked to connect again. After members have connected, an Owner opens **Organization settings > Connectors** in claude.ai and removes each custom connector that points at the old domain.